"How sure is this?" asks Tomás, a new hire on the help desk of a hotel-booking service, every time he gets a researched answer to pass along. Without that signal he cannot tell a documented fact from a guess.

The `/customer-research` skill in Anthropic's customer-support plugin tells Claude to always assign a confidence level to a research answer and to communicate it. There are four levels: High, Medium, Low and Unable to Determine. The last is for cases where no relevant information turns up, or where the question needs specialized knowledge the sources lack.

In the research brief that the skill defines, the level sits directly under the answer, followed by an explanation:

```
**Confidence:** [High / Medium / Low]
[Explain what drives the confidence level]
```

Tomás can therefore read both the rating and the reason for it before he replies.